Monday morning finds Aisha, a development director at a community theater, facing a crowded inbox, a packed calendar and a board presentation she has not started. She cannot tell which emails need her personally and which can sit.

Several abilities of Claude Duet, Anthropic's proactive agent in research preview, line up with her list. It can send a morning brief, and it can flag what needs the user in their inbox and calendar. It can draft replies, which the user then approves, so the decision to send stays with Aisha. It can also put together a brief, a deck or a dashboard, which covers the board presentation. She would ask for the deck by sending Claude Duet a message, and it works with the apps that she connects.